**Q: Which Claude Code version came with the Claude Desktop update from August 30, 2026? I'm matching versions for a bug report.**

Claude Desktop v1.40609.1, released on 2026-08-30, updated the bundled Claude Code CLI to version 2.1.255. "Bundled" means the copy of the Claude Code command-line tool that ships with the desktop app. That bump was the only change listed for the release: Code, Cowork and third-party (3P) deployments had no user-facing changes in v1.40609.1. For your report, the pairing is Claude Desktop v1.40609.1 with Claude Code CLI 2.1.255. Other desktop releases bundle other CLI versions, so confirm which desktop version the affected computer was running.